# Troubleshooting: a Claude Code hook is slowing the session

**Symptom.** Claude Code pauses around tool calls or prompts, and you suspect one of your hooks, the commands it runs automatically at lifecycle events.

**Capture the log.** Details of hook execution go to the debug log file, and the `--debug` flag prints nothing to the terminal. Choose one of these:

```bash
claude --debug-file ./hooks-debug.txt   # log goes to the path you name
claude --debug                          # read ~/.claude/debug/<session-id>.txt
```

**Find the timings.** In Claude Code v2.1.296 or later, search for `Hooks:` lines ending in a duration. Every command hook on a tool event, `UserPromptSubmit`, `SessionStart`, `Stop`, and several other events leaves one when it finishes, regardless of what it printed:

```text
Hooks: PostToolUse:Write [.claude/hooks/log-write.sh] finished with status 0 (31ms)
```

From left to right, the line holds the event name joined by a colon to the tool name or other matched value, the command in brackets, the plugin if the hook came from one, the way the run ended, and the time taken.

**Read the ending.** Besides `finished with status`, a run can end as `timed out after <N>ms`, `cancelled`, `moved to the background`, or `failed to start`.

**If there is no duration.** Some events, including `Notification`, `SessionEnd`, and `PreCompact`, produce a `completed with status` line that carries no timing.

**If you need matching details.** Set `CLAUDE_CODE_DEBUG_LOG_LEVEL=verbose` to add lines such as hook matcher counts and query matching.